The author of a linting plugin for Claude Code ships a shell script with it, and the script also installs a few dependencies and keeps a history of past results. She has been storing everything next to the script and worries about what happens to those files at the next release.

Claude Code gives plugin hooks, the automatic handlers a plugin defines, two separate path placeholders. `${CLAUDE_PLUGIN_ROOT}` is the plugin's installation directory and is the one for scripts bundled with the plugin:

```json
"command": "${CLAUDE_PLUGIN_ROOT}/scripts/format.sh"
```

`${CLAUDE_PLUGIN_DATA}` is the plugin's persistent data directory, meant for dependencies and state that should survive plugin updates. She keeps calling her shipped script through the first placeholder and moves the installed dependencies and the history file under the second.